In a school's field-trip form processor, a `continue` statement skips any form that Claude fails to convert, so one student silently disappears from the bus list. The processor uses structured outputs on the Claude API with a model later than Claude 5.5. That form ended with `stop_reason: "schema_enforcement_failed"` twice, and a review showed the prompt and the JSON schema asking for identical keys and values.

At that point the request should be logged or sent to a person, not dropped. Looping on resends might not help, for two reasons. The input may lack a value that the schema requires, such as a form with the pickup time left blank. Or the input may be a case the schema can't express, such as one form covering two siblings. A review queue lets office staff handle it.